**Briefing for the enablement lead of a Claude rollout**

You are designing how employees learn Claude. Claude Academy's playbook lists five principles behind the fastest, deepest value: executive sponsorship that stays visible after the kickoff email, curated first experiences aimed at high-value use cases, early connectors, a champion network in place first, and governance (connector approval, skill creation, access policies) settled from Day 1.

**Prepare the champions before the users.** Champions are enthusiastic adopters, and every team needs one who can demo, troubleshoot and evangelize. Ask admins to let them create skills, which are instructions that tell Claude how to perform a task, and to consider peer-to-peer skill sharing for the pilot group. Schedule a 30-minute orientation covering skills, plugins (packages of skills and connectors) and the governance model in use. Open a cross-department Slack channel or Teams group for them, point them to Anthropic's pre-built plugins as starting points, and recognize their contributions.

**Teach in stages.** Put hands on keyboards whenever you can, and draw on Anthropic's research-backed AI Fluency principles. Users typically advance like this:

1. They complete a single task with a connector, which gives Claude access to a tool such as Salesforce or GitHub. This is the Activation phase, and it applies to every user.
2. They grow competent with skills and plugins.
3. Claude runs workflows for them automatically.

**Guard against the chat trap.** Users default to short prompts with no connectors. Your sessions must show delegation and chat side by side, and users should be pushed to authenticate connectors when they get provisioned.